An application on Claude Managed Agents may run sessions for many users, each with their own credentials for a third-party service. Those per-user credentials can be registered a single time and then pointed to by ID whenever a session is created. The stores that hold them are called vaults.